A consultant writes setup guides for clients who supply their own encryption keys for Claude projects, some on AWS and others on GCP or Azure. She wants each key limited to the project it was made for and is unsure what each client must configure.

The value she needs is `compartment_id`, a field of the Claude API's Workspace object, returned by Create Workspace (`POST /v1/organizations/workspaces`). It identifies the Workspace's encryption compartment.

What to do with it depends on the cloud. For an AWS KMS customer-managed encryption key (CMEK) that isn't bound to a user profile, the client references `compartment_id` in the KMS key-policy condition, which scopes the key to that compartment. On GCP and Azure, Anthropic enforces the compartment binding automatically, so those clients do not need to reference the value in their key configuration. Her AWS guide gets the key-policy step, and the other two guides omit it.